A market-news digest lets Claude search the web before writing each summary. The developer set every stored prompt section to last an hour, yet the usage logs list five-minute writes that nothing in the code asked for. He suspects a bug in his request builder.

The likely source is the web search itself. Web search is a server tool on the Claude API, and server tool results are cached automatically under prompt caching. When such tools are in use, the response can report `ephemeral_5m_input_tokens` writes that the request did not specify.

That field sits in the `cache_creation` object inside `usage`, next to `ephemeral_1h_input_tokens`, where the writes he requested with `"ttl": "1h"` are counted. Both values add up to `cache_creation_input_tokens`. He can check whether the unrequested 5-minute writes line up with requests in which a search ran.